A campsite reservation service has a small web server that receives event notifications about its Claude agent. So far it accepts any payload that looks like the right JSON, and the developer wants a real check.

For self-hosted Claude Managed Agents (beta), the variable for this job is `ANTHROPIC_WEBHOOK_SIGNING_KEY`, which verifies incoming webhook payloads. You set it yourself, and it goes on the webhook handler host:

```bash
export ANTHROPIC_WEBHOOK_SIGNING_KEY="..."
```

While editing settings, the developer wonders whether an API address is needed too. `ANTHROPIC_BASE_URL` overrides the default API endpoint. It is optional, and it is set on the worker host, the machine whose worker serves the `self_hosted` environment's queue. The campsite team is content with the default endpoint and leaves it unset.